**Two products, one mismatch.** *One of our products logs in through Spring Security, the other through WorkOS. Both expect RS256 and reject ID tokens from Sign in with Claude. What do I change in each?*

Set both to ES256, the algorithm that Anthropic uses until an app is switched to RS256 in the Claude Console.

- **Spring Security:** configure a resolver that returns ES256 as the expected algorithm. Its Advanced Configuration docs for OAuth 2.0 login cover this: https://docs.spring.io/spring-security/reference/servlet/oauth2/login/advanced.html
- **WorkOS:** open the OIDC connection's **Advanced settings** and set **ID token signing algorithm** to ES256.

The WorkOS field shares its label with a Claude Console setting, but it changes only what WorkOS accepts. Sign in with Claude is a Beta Service and might not suit production use.